**The log says something is blocking, but not who**

A developer upgrading a car-rental quoting agent sees `a migration still waits for {lock}` over and over in the migration log of self-hosted Claude Managed Agents. The team has agreed that the blocking transaction can go, yet nobody knows its process ID.

There are two places to find that `pid`. Check the log line itself first. If the line carries none, find the waiting migration's row in `pg_stat_activity` and call `pg_blocking_pids(pid)` on it to get the blocker.

With the number in hand, run:

```sql
SELECT pg_terminate_backend(<pid>);
```

This ends the transaction and discards everything that it hadn't committed, so letting it finish is preferable when that is an option. Once the migration's Job finishes or fails, run `helm upgrade` again.